**Rotating a repo token when all you hold is the session (Managed Agents, Ruby)**

With only a session object and a replacement GitHub token in hand, Ruby code needs two steps in Claude Managed Agents (beta). A mounted repository is a resource of the session with an ID of its own, and that ID has to be looked up before anything can be changed. `client.beta.sessions.resources.list(session.id)` does the lookup. The second step passes the ID, the session ID and the token, with no repository URL and no mount path, to `client.beta.sessions.resources.update`.

```ruby
# Step 1: find the repository resource (here, the first entry)
listed = client.beta.sessions.resources.list(session.id)
repo_resource_id = listed.data.first.id

# Step 2: set the token
client.beta.sessions.resources.update(repo_resource_id, session_id: session.id,
  authorization_token: "ghp_your_new_github_token")
```